A legal operations manager is briefing new hires and wants to know what a newly opened engagement's record will contain. In Anthropic's claude-for-legal repository, the ai-governance-legal plugin's matter-workspace skill writes a `matter.md` file for each matter from a fixed template.

The file starts with a work-product header that differs by role, per the plugin config's `## Outputs`. A title naming the client and a short description comes next, then four fields:

```markdown
**Slug:** [slug]
**Opened:** [YYYY-MM-DD]
**Status:** active
**Confidentiality:** [standard / heightened / clean-team]
```

The slug is the matter's lowercase, hyphenated identifier. Six sections follow: Parties (client and counterparty), Matter type, Key facts, Matter-specific overrides, Related matters and Notes on confidentiality. Key facts runs 2–5 sentences covering what the matter is about, who the stakeholders are, what is at stake and what differs from the default playbook.